`AnthropicFullAccess` is a managed policy that grants both IAM actions for rate limit increase requests on Claude Platform on AWS: `aws-external-anthropic:ListAccountRateLimitIncreaseRequests` and `aws-external-anthropic:CreateAccountRateLimitIncreaseRequest`. With any other policy, other AWS managed policies included, read the policy document to confirm. The actions are account-scoped, so each needs a statement with `"Resource": "*"` that allows it. Statements for workspace ARNs don't grant them, even when they use a `List*` or `Create*` wildcard.